A backend developer wants Claude Code to run a script that lists his cloud storage buckets, but the command can't find his AWS login. He has been copying the credentials into the project folder to get around it.

The cause is Claude Code's Bash sandbox, which by default hides common credential locations such as `~/.aws` from sandboxed commands on macOS, Linux, and WSL2 (v2.1.341 or later). Instead of copying files, he can add the exact path `~/.aws` to `sandbox.filesystem.allowRead` in his user settings. Sandboxed commands can then read that one location while the others stay hidden.

To turn the whole hidden list off, he would set `sandbox.credentials.preset` to `"none"` in the same file. If his organization restricts `allowRead` to managed settings, he asks his administrator to make the change.